**Q: What can Claude Sonnet 5.5 and Claude Haiku 5.5 actually inherit when a conversation lands on them?**

From recent models, not much. Looking at Claude Opus 5 and the Fable, Mythos, 5.5, and 5.6 models, Claude Sonnet 5.5 reads thinking blocks from just two: itself and Claude Haiku 5.5. Haiku 5.5 reads only its own, so it can't use Sonnet 5.5's reasoning.

Older reasoning does carry over. As with every Claude model, both read blocks from Claude Opus 4.8, Sonnet 5, Haiku 4.5, and earlier Opus, Sonnet, and Haiku models.

That gives a result people don't expect: Haiku 5.5 reads a block written by Opus 4.8 but not one written by Opus 5. A block it can't read is dropped for that request, with no error and no charge.